MIRA is T-Mobile's AI-powered system for investigating customer issues. As Anthropic's December 17, 2026 article described it, MIRA agents, powered by Claude, search T-Mobile's systems and code for the root cause, find the error, and write a proposed fix. They send that fix to the developer who owns the code, and an engineer reviews and approves it before it ships.